**How long local session transcripts are stored**

Local session transcripts are a Compliance API data type with a default storage period of 6 years. They originate in sessions on users' machines, in apps such as Claude Code and Cowork. A finite custom conversation retention period replaces the default when the organization has set one, using the Data and privacy page under **Organization settings** in claude.ai. Local sessions under zero data retention (ZDR) are not captured, and organizations with HIPAA readiness enabled have a 30-day period.